**`syncClaudeAiSkills` and `syncClaudeAiPlugins`**

`syncClaudeAiSkills` and `syncClaudeAiPlugins` are Claude Code managed settings. Setting both to `false` stops a Claude organization's skills and plugins from syncing to Claude Code while leaving them available in Claude itself. This is narrower than turning off Skills for a Team or Enterprise organization, which also halts the sync and removes the skills and plugins that had already synced to Claude Code. Turning off Cowork has no effect on the sync to Claude Code.